Kenji develops a note-taking app with a built-in assistant. Users can connect third-party Model Context Protocol (MCP) servers, and some of those servers want to display their own interactive panels. His quick prototype pastes their HTML straight into his app's page, which makes him uneasy.

The unease is warranted: hosting interactive UI content from potentially untrusted MCP servers requires careful security consideration. MCP Apps, specified in SEP-1865 (created 2025-11-21, Final), responds with iframe sandboxing. All UI content runs in sandboxed iframes with restricted permissions, and the sandboxing is mandatory.

As the host, Kenji's app should render every server-supplied panel in such an iframe and talk to it over MCP JSON-RPC. The full threat model analysis and mitigations are in the full specification in the modelcontextprotocol/ext-apps repository, and the current specification takes precedence over the SEP's historical text.